Yuki, a data analyst at a publishing house, has been asked to prove that a new Claude-based handbook assistant works, and she does not know what a test set for it should contain. The Claude Cookbook's retrieval augmented generation (RAG) guide, published July 2, 2024, offers a model. It evaluates its pipeline, which answers questions over the Claude Documentation, with a synthetically generated dataset of 100 samples. Every sample has three parts:

- a question
- the documentation chunks (pieces of documents) that the retrieval system is expected to retrieve for that question
- a correct answer

The guide loads the set in Python:

```python
import json

with open("evaluation/docs_evaluation_dataset.json") as f:
    eval_data = json.load(f)
```

In the JSON these parts appear as `question`, `correct_chunks` and `correct_answer`. Yuki can write her handbook samples with the same three parts.